**Q: We use Claude Platform on AWS. Do I still send the External Storage registration to `api.anthropic.com`, and does the payload change?**

The host changes. On Claude Platform on AWS, the beta Create External Storage request is a POST to:

```
https://aws-external-anthropic.$AWS_REGION.api.aws/v1/organizations/external_storage
```

In Anthropic's curl example for that platform, the JSON body is identical to the direct Claude API version, and so are the `anthropic-version: 2026-10-21` and `anthropic-beta: efs-2026-10-01` headers. The body for an S3 bucket looks like this:

```json
{
  "provider_config": {
    "account_id": "111122223333",
    "bucket_name": "acme-safety-retention",
    "region": "us-east-1",
    "type": "aws"
  },
  "user_profile_id": "uprof_01SDCCSbTxrXDpWc1phhtcfK"
}
```

Authentication differs too: the AWS request is signed with AWS SigV4 instead of carrying a Bearer API key.